A 403 for a missing scope is not free on most Compliance API endpoints. When a key is valid but lacks the scope that the endpoint requires, one quota unit is consumed before the 403 is returned. Security posture is the exception: it checks the scope before the rate limit, so its scope 403 uses no quota. The fix is to create a key that carries the missing scope, then resend.